**Briefing for HR business partners: local hiring rules and the attorney gate**

HR business partners who use the hiring-review skill in Anthropic's employment-legal plugin (anthropics/claude-for-legal on GitHub) should know what it researches and where it stops.

*What gets researched.* For every hire, the skill directs Claude to consult the jurisdiction table in `~/.claude/plugins/config/claude-for-legal/employment-legal/CLAUDE.md` and to look into four common categories: pay transparency, ban-the-box, salary-history limits, and required offer-letter or onboarding notices. Primary sources are to be cited and confirmed as current.

*Why the job posting matters.* Where a jurisdiction requires a salary range in the posting, the pay-transparency check compares the offer with that posted range. Recent amendments and new enforcement guidance are part of the research.

*What the candidate was asked.* Ban-the-box refers to limits that a jurisdiction or locality may place on the timing or scope of criminal-history inquiries. The salary-history check looks for restrictions on asking about prior pay or relying on it.

*Where the skill stops.* If your configured role is Non-lawyer, Claude is instructed to ask whether an attorney has reviewed the offer before it gives a "Clear to send" recommendation or a final letter for signature. Without an explicit yes, it is not to issue "Clear to send", though a marked draft flagged for attorney review is fine. The skill explains that an offer letter is a contract whose covenants, classification and jurisdiction-specific terms are hard to reset after sending.

*What you receive instead.* The skill supplies a brief for the attorney. It sets out the candidate, role and jurisdiction, the classification call, covenant enforceability, local requirements, unresolved points, risks such as misclassification liability or a missing required notice, and questions to raise. For referrals it names professional regulators such as a US state bar or the SRA/Bar Standards Board in England & Wales.